`/review-fi-portfolio` is the LSEG Financial Analytics Plugin's command for reviewing a fixed income portfolio, and the review includes pricing, cashflows and scenario analysis. The plugin, a partner-built entry in Anthropic's anthropics/financial-services GitHub repository, also ships the `fixed-income-portfolio` skill. That skill's domain knowledge consists of portfolio analytics, key rate duration, cashflow analysis and scenario testing.